**Access denied** is a message that Claude Desktop on Claude for Government can show after a model leaves your seat tier, the organization-assigned tier that controls which models you get. The removed model stops working at once, and the app may instead say that a model isn't available to you. Fully quit Claude Desktop and reopen it so that the model picker updates, then choose another model.